**Before I start, I need to merge my Google Ads, Meta and GA4 CSVs into one master sheet, right? That's always the slowest part of my week.**

No, leave them as separate files. Put the Google Ads, Meta and GA4 exports together in one working folder, the folder on your machine that you point Claude Cowork at. With all the sources in one place, the analysis joins spend to conversion across the platforms, and you don't stitch any CSVs together. A folder holding `google-ads-export.csv`, `meta-ads-export.csv` and `ga4-conversions.csv` side by side is the intended arrangement. Your part is collecting the exports in that single folder, along with the campaign brief and last period's recap deck.